**Five mistaken beliefs about fallback credit, corrected**

Fallback credit is in beta on Claude Platform under the header `fallback-credit-2026-07-01`. It works through a credit token that a refusal can include and that a retry on another model redeems.

**"A token from a message thread can be used repeatedly until it expires."** Such a token works one time. Presenting it again returns a 400 `invalid_request_error` with the text `fallback_credit_token: has already been redeemed; retry without it`, and the request should then go out with no token.

**"My SDK code needs its own loop for `redemption temporarily unavailable`."** That error carries the status 529 `overloaded_error`, and the SDK already retries that status on the developer's behalf.

**"The retry failed because my serializer reordered the JSON keys."** Neither key order nor whitespace matters. A useful comparison logs the two bodies and the two `anthropic-beta` headers, from the refused request and from the retry, and looks for differences in content.

**"A `best_effort` test costs nothing."** Sending the token with `mode: "best_effort"` in a test does reveal the cause of a problem, through the `reason` value in the response. The request is billed all the same.

**"The wrong-organization message is worded identically on every platform."** Claude Models on Google Cloud (Google managed) and Amazon Bedrock report `fallback_credit_token: does not belong to this account`. Code that matches only on `this organization` misses it there. Whichever wording appears, resend with the same credentials as the refused request.